Femi, a support team lead, notices that a memory store's last-changed time moved on a day when all anyone did was archive it. He is reading results from `anthropic_beta_bedrock_memory_stores`, a data source in the Anthropic Terraform provider (public beta), and the explanation lies in the three time attributes on each entry of `items`. `created_at` is when the memory store was created. `archived_at` is when it was archived, and it is null if the store hasn't been. `updated_at` is when the store was last changed, and archiving the store sets it too, the first time only. The first archiving therefore accounts for the shift he saw. Archived stores are left out by default, so he needs this block to see them:

```hcl
data "anthropic_beta_bedrock_memory_stores" "history" {
  include_archived = true
}
```